**How many thinking blocks to remove after a signature mismatch**

The number of thinking blocks to delete from a rejected Claude API request depends on the shape of its history. If any message has `role: "system"`, or two consecutive messages share a role, all thinking blocks have to go. Otherwise, deletion starts at the block that the error identifies as `messages.N.content.M` and covers each later thinking block. One retry follows. This manual stripping answers the history-editing check's 400, "The block is bound to a different conversation", seen on models like Claude Fable 5.2 after edits to tools, system prompt or prior messages.